`@zoom/videosdk-zoom-ui-toolkit` is the npm package for the Zoom Video SDK UI Toolkit, a pre-built video UI library for the web. The Zoom plugin's `ui-toolkit/web` skill installs it together with `jsrsasign`, then adds `@types/jsrsasign` as a development dependency:

```bash
npm install @zoom/videosdk-zoom-ui-toolkit jsrsasign
npm install -D @types/jsrsasign
```

The skill notes that React support depends on the UI Toolkit version. It advises checking the peer dependencies of the installed version, and it says that React 18 is commonly required.